`eager_input_streaming: true` is a setting on a Claude API tool that streams the tool's input as it is generated. When it is absent, the API buffers each tool-input parameter, and `input_json_delta`, the delta carrying tool input, arrives in one burst at the end. This TypeScript example uses the beta helper `betaZodTool` on `@anthropic-ai/sdk` 0.136.0 or later.

```typescript
import { betaZodTool } from "@anthropic-ai/sdk/helpers/beta/zod";
import { z } from "zod";

const getWeather = betaZodTool({
  name: "get_weather",
  description: "Get current weather for a location",
  inputSchema: z.object({ location: z.string() }),
  run: async ({ location }) => `72°F and sunny in ${location}`,
  eager_input_streaming: true,
});
```